**Inheriting someone else's setup**

On her first week at a real estate listings company, a developer takes over Claude's network settings with no handover notes. She needs to see everything that the previous owner permitted or refused.

The Claude Tag API (beta, Claude Enterprise organizations only) lists a Claude Tag Bundle's domain entries, its allow and block rules for named hosts. The result is a paginated list, newest first, and the Python SDK fetches more pages as the loop runs:

```python
client = anthropic.Anthropic()

domains = client.beta.organization.claude_tag.bundles.domains.list(
    "capp_011CZkZjLP1cWxj5EtMmdgbq"
)

for domain in domains:
    print(domain.id, domain.match.hosts)
```

Entries added in claude.ai appear too, and some can be read-only entries that the API can't update or delete. Hosts that credentials allow are left out, so she also reads the Bundle's credentials.